**How long can my chain of backup models be on a Claude Messages request? I was thinking five or six.**

Three is the maximum. Server-side fallback (beta) accepts a `fallbacks` list of up to three entries, and after a refusal the API tries them in the order given until one answers. Every model in the list must also be among the permitted fallback models of the model you requested. This Python SDK call names two for `claude-opus-5-5`:

```python
client = anthropic.Anthropic()

response = client.beta.messages.create(
    model="claude-opus-5-5",
    max_tokens=1024,
    fallbacks=[
        {"model": "claude-opus-5"},
        {"model": "claude-opus-4-8"},
    ],
    messages=[{"role": "user", "content": "How do I harden an SSH server?"}],
    betas=["server-side-fallback-2026-07-01"],
)
```

Here `claude-opus-5` runs first, ahead of `claude-opus-4-8`.